**Snapshotted versus live comparison of dream results**

Two questions come up after Dreaming finishes for a Claude Managed Agent: what did this dream change, and how do several dream-written memory stores differ from each other? Anthropic's "Agents that remember" workshop answers each with a separate part of the Console. For a snapshotted comparison showing one dream's changes, follow the link inside that dream's detail view. For a live comparison, in which output stores are set against one another, open the **Memory Stores** page.